An auction house prints lot descriptions as its Claude agent writes them, and after a network blip lot 17 came out of the printer again. The fix needs a memory of what has already gone by.

The Java reconnect pattern for Claude Managed Agents uses a single `HashSet<String>` named `seenEventIds`. With `stream` already opened by `streamStreaming(session.id())`, the history loop adds every past id. The live loop adds too, and since `add` returns false for an id already present, that event is skipped:

```java
var seenEventIds = new HashSet<String>();
for (var past : client.beta().sessions().events().list(session.id()).autoPager()) {
    Optional<Map<String, JsonValue>> obj = past._json().orElseThrow().asObject();
    seenEventIds.add(obj.orElseThrow().get("id").asStringOrThrow());
}
for (var event : stream) {
    Optional<Map<String, JsonValue>> obj = event._json().orElseThrow().asObject();
    if (!seenEventIds.add(obj.orElseThrow().get("id").asStringOrThrow())) continue;
    // handle the new event
}
```

This is beta-namespace code, and iterating `stream` directly requires Java SDK 3.3.0+.